Moving an MCP (Model Context Protocol) message from one side of a connection to the other takes rules for framing, delivery, carrying request metadata, and signaling cancellation or termination. What the message means stays fixed no matter which channel carries it, because message patterns and semantics live in the core protocol. Revision 2026-07-28 of the MCP specification assigns the delivery rules to the transport and describes a transport as a binding.